TAMKO's AI Summit is a virtual event where the shingle manufacturer's employees show how they use AI. The first took place in July 2025, with 16 TAMKO people presenting real use cases and more than 200 employees dialed in. It followed a January 2025 mandate from the manufacturing VP to use AI ten times a day. CEO David Humphreys told Anthropic that every summit asks what the business problem was, how AI was applied and what the value was. Five had been held by then, and the most recent was the first to feature agents doing real work.